Carta Healthcare's business model changed fundamentally when it selected Claude as its core LLM, according to Anthropic's case study on the company. Andrew Crowder, Carta's Vice President of Engineering and CISO, said that Claude and Carta's Lighthouse platform transformed the company's clinicians "from manual data hunters into high-value validators." The case study ties this to automating the cognitive work of abstracting unstructured clinical data. Carta reports 100% customer retention, and 90% of its customers also expand their engagement over time.